Lead Follow-Up for GoHighLevel is a plugin from MakeBox that is listed in the Claude marketplace. It shows the user which leads in GoHighLevel are still waiting for an answer and prepares a ready SMS or email for each of them. The plugin does not send these drafts on its own: only the messages the user approves go out.